**What doesn't set a scheduled task's permission mode**

Two things have no effect on the permission mode of a scheduled task, a prompt saved with a schedule, in the Claude tab of Claude Desktop on third-party (3P). The first is an app update, which leaves existing tasks in the mode they had. The second is the user's most recent mode choice for a session, which a new task doesn't inherit. The app version does matter for new tasks: from 19.56994.0 the starting mode depends on `autoModeEnabled`, and on any earlier release the starting mode is always **Manual**.